**Briefing: Anthropic's directory submission portal for Claude plugins (September 25, 2026)**

*What was announced.* On September 25, 2026, Anthropic introduced a new developer portal called the directory submission portal. It gives developers one place to submit a plugin to the Claude directory, follow the plugin through review, and read usage analytics after the plugin goes live. The Claude directory is where approved plugins are listed.

*What a plugin is.* A plugin for Claude is a package that holds MCP connectors, Agent Skills, or both. Anthropic describes plugins as the main way for third-party developers to build extensions for Claude. The company framed the launch around reach, stating that millions of people connect Claude to their apps, work tools, and data every day, and that it was making it easier for developers to reach them.

*What was still to come.* Anthropic said that one discovery experience would roll out across Claude and Claude Code over the weeks following the announcement. On September 25, 2026, this was a stated plan, described in the future tense.

*What existing developers must do.* No action is required of them. According to the announcement, anyone who already has a skill, a connector, or a plugin on the Claude directory does not need to make any changes following the launch of the portal.